At a freight-tracking startup, a Python script generates an agent definition and pipes it straight into a command that creates the agent. The pipeline behaves inconsistently, as though the generated text sometimes never arrives.

The cause is how Anthropic's `ant` CLI for the Claude API reads standard input. It checks stdin once and waits at most 10 ms. If nothing has arrived by then, it doesn't read stdin at all. A command that is still running may not have written anything in that window, so both of these forms are unreliable (`beta:agents` is the beta Managed Agents resource):

```sh
python3 gen.py | ant beta:agents create
ant beta:agents create < <(python3 gen.py)
```

The body needs to be ready when `ant` starts. A heredoc, `< file`, or a bash/zsh here-string achieves that. For generated output, capture it first:

```sh
body=$(python3 gen.py) && ant beta:agents create <<<"$body"
```